A seed-catalog company moves its planting-advice agents to Amazon Bedrock. The developer edits the settings file of the self-hosted Claude Managed Agents server, adds AWS variables to `docker-compose.yml`, and wonders whether bouncing the containers is enough to finish the job.

In this case it isn't. Changing the inference provider takes four steps: place the provider's `inference:` sample in the settings file, give the server the credential, restart the servers, and check the provider. The third step has a catch on Docker Compose, where a restart does not reread `.env` or `docker-compose.yml`. Since the credential step touched one of those files, the developer replaces the restart with this command:

```bash
docker compose up -d
```

Had neither file changed, an ordinary restart would do. Either way, checking the provider comes last.